**Q: How does Claude find out which other agents or sessions it can message in Claude Code? I don't see a tool for it in my session.**

The tool is `ListAgents`. It lists the agents and sessions that Claude can message with `SendMessage`, and it backs the `/list-agents` command. `ListAgents` appears only in sessions where cross-session messaging is enabled, so a session without that feature enabled won't show it. Check that setting first. The two tools divide the work: `ListAgents` shows who is reachable, and `SendMessage` sends the message to an agent team teammate, a subagent that Claude resumes, or one of your other Claude Code sessions.